Wei Ling maintains an HR sync job for a hotel chain. It already edits Zoom profiles with PATCH, and she is now adding a step for staff whose email address has changed. She is about to reuse the same method and stops to check.

For the Zoom Users API, as listed in the Zoom plugin in Anthropic's knowledge-work-plugins repository, four user updates use PUT rather than PATCH:

```
PUT /users/{userId}/email             userEmailUpdate
PUT /users/{userId}/password          userPassword
PUT /users/{userId}/status            userStatus
PUT /users/{userId}/presence_status   updatePresenceStatus
```

The names on the right are operation IDs. Her email step needs PUT `/users/{userId}/email`, while the general profile update stays PATCH `/users/{userId}`. Status and presence status are separate paths. A user's presence status can also be read, with GET `/users/{userId}/presence_status`, whose operation ID is `getUserPresenceStatus`.